Fatima is halfway through a grant application with Claude, due tomorrow for her community garden, when a message appears telling her she has reached the daily time she chose. She worries that she is finished for the day. The message is a break reminder, an optional Claude control that shows a nudge when a person hits their own daily time amount. It gives her three choices: stop, snooze the reminder, or dismiss it and keep going. With the deadline so close, she can dismiss it and return to the budget narrative, since the reminder is not a hard lock. Break reminders are in beta on Free, Pro, Max, and Ultra plans, and Fatima can adjust hers under Settings > Wellbeing (Settings > Time and focus in the older layout).